**Letting Claude tell the person that a request went unanswered**

For Claude to explain that a server's form or link got no answer, the server has to say so in its tool result. A remote Model Context Protocol (MCP) server on specification version 2026-07-28 does this with an ordinary result stating that its request for input wasn't answered, and Claude can then pass that on to the person. The moment to return that result is when an elicitation request comes back as `cancel`.